A DevOps chat assistant answers on-call engineers using Claude Fable 5.2, and its author wants a second Claude model to pick up any request that the first one declines, all from a single TypeScript call.

Server-side refusal fallbacks on the Claude API do this: after a policy decline, the API re-runs the request on the fallback model in the same call. The feature is in beta, so the call goes through `client.beta.messages.create` with a `betas` entry, and `fallbacks` lists the model to use:

```typescript
const response = await client.beta.messages.create({
  model: "claude-fable-5-2",
  max_tokens: 16000,
  betas: ["server-side-fallback-2026-07-01"],
  fallbacks: [{ model: "claude-opus-4-8" }],
  messages: [{ role: "user", content: "Explain this firewall log." }],
});
```

The fallback model can refuse too, so `stop_reason` still needs checking. The parameter is rejected by the Batches API, unavailable on Amazon Bedrock, Vertex AI and Microsoft Foundry, and not listed for Claude Platform on AWS.